**`--server <name>` and the MCP Inspector TUI**

The `--server <name>` flag, which picks a single entry in the MCP Inspector CLI, does not exist in the MCP Inspector TUI (the Inspector's terminal interface). The TUI instead reads a catalog or config file, loads every Model Context Protocol server listed in it, and presents them as an on-screen list from which you choose.